The `mcp-proxy` image for MCP tunnels on Claude Platform, currently a research preview, holds more than the routing proxy. It also carries a binary that provisions credentials next to the proxy and cloudflared containers when programmatic access is in use, and that offers `renew-cert`. Compose users meet it as a profile with the `setup` service, and Helm users meet it as the pre-install setup Job. Its canonical name is the setup component, sometimes written as setup CLI or setup hook.